Set Up Slack Channel confirms four conditions first and returns `404` when one fails. The channel has to be in the workspace, must not be archived, and must be visible to Claude's Slack app. The workspace also needs the app installed. Where your organization owns the workspace through a Slack Enterprise Grid, the installation has to be on the Grid. The request is part of the Claude Tag API, which is in beta for Claude Enterprise organizations only, and these conditions are checked in Slack.